Slicing an agent's history at a fixed offset can separate a tool call from its result. If the older slice ends on an `assistant` turn that called a tool and the result sits in the kept part, the Claude API rejects the compaction request, since that call has no result among the messages sent. Shifting the boundary until the call and its result fall together fixes the problem. This is the placement rule for the cut point in keep-tail compaction, a beta feature: cut where no tool call remains open.